**Page 12 of my local session export failed with a Compliance API 503 ending in "Try again shortly." Do I move on to the next page?**

Stay on the page that failed. The request returned no data, so resend it with the same `page` cursor after exponential backoff (1 second to start, doubling up to 60 seconds).

Two messages on the local session endpoints, which serve sessions run on users' machines, end that way. "The local-sessions index is temporarily unavailable" results from load or a backend condition and is transient. "Captured content is temporarily unavailable" is usually transient, but not always: in an organization with a customer-managed encryption key, the messages endpoint keeps returning it for as long as that key cannot decrypt the content.